**Q: Enterprise features for deploying Claude Cowork: what's the list?**

Anthropic's on-demand webinar "Deploying Claude Cowork across the Enterprise — with PayPal" presents these as new enterprise features:

- **Role-based access controls** scope who gets what, by group.
- **Group-level spend caps** are meant to make costs predictable.
- **Usage analytics and OpenTelemetry support** provide monitoring.
- **Granular admin controls** apply to connectors and tools.

Together they address access, cost, monitoring, and control of connectors and tools. In the same session, PayPal describes how these controls have shaped its own deployment plan for Claude Cowork.